**Q: My team always wants margins and per-share numbers right on the P&L. Which ones does the initiating-coverage skill's template show?**

The income statement template in Task 2 of the initiating-coverage skill, in the equity-research plugin of Anthropic's financial-services repository, places ratio rows directly under the lines they describe. They include YoY (year-over-year) revenue growth %, gross margin %, EBITDA margin %, EBIT margin %, tax rate % and net margin %.

Per-share data appears at the bottom in both forms:

```
SHARES OUTSTANDING
Basic shares (M)
Diluted shares (M)

EARNINGS PER SHARE
Basic EPS
Diluted EPS
```

Share counts are in millions, and EPS (earnings per share) is formatted as `$X.XX`.